Sometimes the requested model refuses, the Claude API passes the request to a second model, and that one refuses too. Among the reasons a refusal survives server-side fallback, the beta feature for retrying refused requests on other models, this double decline is the most probable, and rewording the request is the remedy. You can recognize it by the presence of a `fallback_message` entry. Diagnosis of any remaining refusal begins with `stop_details` and `usage.iterations`.